**Sandboxes on GKE, self-hosted Claude Managed Agents, want to return to 0.16.x. Any cluster version constraint?**

Yes. When your sandboxes run on Google Kubernetes Engine (GKE), go back to release 0.16.x or earlier only if the cluster is still on GKE 1.35. The rollback method makes no difference here. The condition holds if you redeploy the old release on the migrated database, and it holds equally if you restore your database backup. Check the cluster's GKE version before planning the rollback: if it is no longer on 1.35, don't return to 0.16.x or earlier.